**Civitatis in the Claude Marketplace: An Overview**

Civitatis is a plugin in the Claude marketplace for travelers who want to search for, plan and book guided tours, day trips and activities. Its reach is destinations worldwide, and its marketplace listing sums up its purpose in one line: "Search, plan, and book tours and activities worldwide with Civitatis."

The plugin shares its name with the company behind its data. According to the listing, the plugin is built on real-time inventory and pricing from Civitatis. The listing calls that company one of the leading online marketplaces for tours and activities and says it covers destinations across Europe, the Americas and beyond. That description of the company's standing is the listing's own claim.

A conversation with the plugin can begin with nothing more than a city. When a traveler asks about one, the plugin replies with an interactive carousel, a browsable set of top-rated activities that shows prices, duration and categories. The traveler can narrow the results by type, choosing among walking tours, museums, food experiences, free tours and more.

Seven tools come with the Civitatis plugin:

- add-to-cart
- check-availability
- check-availability-batch
- get-activity-detail
- list-activities
- search-activities
- suggest-itinerary

Two of the seven names refer to availability and two to finding or listing activities. The remaining three refer to the cart, the details of an activity and itinerary suggestions.